Fable and Mythos models are supported for permission policies in Claude Managed Agents (beta), which control the agent, MCP and custom tool calls that can run. The Fable IDs are `claude-fable-5-2`, `claude-fable-5-1` and `claude-fable-5`. The Mythos IDs are `claude-mythos-5-2`, `claude-mythos-5-1`, `claude-mythos-5` and `claude-mythos-preview`. A number of Opus, Sonnet and Haiku models are supported alongside them.